A device manufacturer has been told by a trial site that its experimental heart monitor harmed a participant in an unforeseen way. The clinical affairs director is evaluating the problem and assumes the reporting clock starts when her evaluation is finished.

The clock started earlier. The FDA clinical protocol template in Anthropic's clinical-trial-protocol skill quotes 21 CFR 812.150(b)(1), which covers a sponsor who conducts an evaluation of an unanticipated adverse device effect under 812.46(b). That sponsor shall report the results to FDA, to all reviewing Institutional Review Boards (IRBs) and to participating investigators within 10 working days after the sponsor first receives notice of the effect. The duty can continue afterward: "Thereafter the sponsor shall submit such additional reports concerning the effect as FDA requests." She counts from the day the company first received notice and schedules the evaluation so the results go out within that period.